A designer who maintains his hiking club's app has just added a backend connector to Claude Code. He is now looking at an empty prompt, unsure whether a further step switches the tools on or whether there is a command language to learn.

What he installed is the Firebase plugin, which connects Claude Code to Google Firebase. Once it is installed, Claude Code gains access to Firebase tools automatically, and he drives them with natural-language prompts. The plugin's marketplace listing offers these examples to try:

```
Query all users from my Firestore collection
Show me the latest Cloud Functions logs
Send a test notification via Cloud Messaging
Get the Crashlytics issues from the last 24 hours
Deploy my Firebase hosting configuration
```

They cover, in order, database records, function logs, notifications, crash issues and hosting. The last one fits his next job, publishing the club's hosting setup.